Retrieving what a file contains, in Anthropic's beta Managed Agents API, starts from a path that is resolved against the runner's working directory. An absolute path is also possible, on the condition that the runner permits it. The path goes in a string field named `file_path`, which belongs to the input of the `read` tool in the `agent_toolset_20260401` toolset.

```json
{ "file_path": "README.md" }
```